A developer who calls Claude Opus 5.5 on the Claude API has nothing to switch on to get the rules that decide which earlier thinking blocks the model can use. They apply through the Messages API, and they apply equally through Managed Agents. The same is true of the other supported models (Claude Fable 5.2, Mythos 5.2, Fable 5.1, Mythos 5.1, Opus 5.6, Sonnet 5.6, Sonnet 5.5, and Haiku 5.5) wherever a platform offers the feature. In both APIs, preserved thinking has the status "always on."